**Which fields turn on fast mode for Claude Opus 4.7, and is it priced differently from the 4.6 version?**

Fast mode, a research preview, added Claude Opus 4.7 on May 12, 2026. Enabling it took the `fast-mode-2026-02-01` beta header plus these two request fields:

```json
{
  "model": "claude-opus-4-7",
  "speed": "fast"
}
```

The result was significantly faster output token generation, charged at premium pricing. The terms weren't different from the earlier version: pricing, rate limits, and waitlist access all matched Claude Opus 4.6 fast mode. Because access went through a waitlist, check your access status as well as the fields and the header.